The configuration tooling at Elena's company pushes application settings as individual keys, and her team doesn't ship blocks of environment variables. She still has to route Claude Code's self-started processes through the firm's required startup script.

Claude Code's `processWrapper` setting suits that workflow. It is a named, top-level settings key that carries the same value as the `CLAUDE_CODE_PROCESS_WRAPPER` variable, namely the absolute path of the corporate launcher:

```json
{
  "processWrapper": "/opt/corp/launcher"
}
```

The key requires Claude Code v2.1.210 or later; earlier versions ignore it as an unknown key, apply no launcher and report no error. Elena should also check whether the variable is already set on any machine, because `CLAUDE_CODE_PROCESS_WRAPPER` takes precedence when both are set. On such a machine, the launcher named by the variable runs and the one named by the key doesn't.